**Q: Shouldn't a session from an organization outside my key's reach come back as 403? My Compliance API handler assumes so.**

Change that assumption, because the Compliance API answers with 404 and the type `not_found_error`. The wording follows the kind of session:

- **Local sessions** (on users' machines): `Local session not found.` This includes IDs that belong to another parent organization.
- **Remote sessions** (in the cloud): `Remote session not found.`

Both messages also cover other causes, such as a session that does not exist, so the 404 doesn't confirm an access problem. To see whether your key can read the session, look for its ID in `GET /v1/compliance/apps/sessions/local` or `GET /v1/compliance/apps/sessions/remote`.